**Q: Before my first Terraform run against Claude Managed Agents on Amazon Bedrock, what should I check? I normally work as an IAM user with a Bedrock bearer token exported.**

**A:** Both habits have to go. With the Anthropic Terraform provider (`anthropics/anthropic`, in beta) on Amazon Bedrock, run Terraform as an IAM role, not an IAM user. Unset `AWS_BEARER_TOKEN_BEDROCK` as well, because the provider stops when it is set. The provider block takes three arguments, shown here with declared variables:

```hcl
provider "anthropic" {
  platform       = "bedrock"
  aws_region     = var.aws_region
  aws_account_id = var.aws_account_id
}
```

Leave `organization_id` out. For the resources in the configuration, use only the provider's Amazon Bedrock types.